**Recreating invoice-style line items for Claude cost**

A finance export that relied on the text label from the legacy cost report's `group_by[]=description` has to assemble its line items from separate fields, since the beta Usage and Cost Analytics API drops `description`. One request can group by all seven replacements, as in this Python SDK call. Expect the true service tier instead of just `standard` or `batch`, cent amounts written like `"123.450000"` instead of `"123.45"`, and a list-price figure in the new `list_amount` field.

```python
import anthropic

client = anthropic.Anthropic()

rows = client.beta.organization.analytics.cost.list(
    starting_at="2026-09-01T00:00:00Z",
    ending_at="2026-10-01T00:00:00Z",
    group_by=[
        "model",
        "cost_type",
        "token_type",
        "context_window",
        "service_tier",
        "inference_geo",
        "speed",
    ],
    limit=1000,
)

for row in rows:
    print(f"{row.group.model} {row.group.cost_type} {row.group.token_type}: {row.cost.amount}")
```